Zero Data Retention (ZDR) for Claude Code on Claude for Enterprise excludes both user and seat management and third-party integrations. Administrative data, such as account emails and seat assignments, is retained under standard policies. Data processed by third-party tools, MCP servers, or other external integrations is not covered by ZDR either, and organizations should review those services' data handling practices independently.